Both halves of a veterinary scheduling product run "on AWS", so its developer assumes that a single retirement date covers them. The appointment reminders call Claude through Claude Platform on AWS, and the visit summaries call it through Amazon Bedrock.

The two are on different calendars. Anthropic's listed model statuses (deprecated, retired) and their dates apply to four platforms: the Claude API, Claude Platform on AWS, Microsoft Foundry and Claude Models on Google Cloud (Anthropic managed). Amazon Bedrock and Claude Models on Google Cloud (Google managed) set their own schedules.

Claude Sonnet 4.5 (`claude-sonnet-4-5-20250929`) shows the gap. It was retired on Nov 30, 2026 for the four platforms, which includes the reminder service, while Bedrock's `bedrock-runtime` still serves it. The developer should record which platform each feature uses and take Bedrock's dates from Bedrock's schedule.